# Code review: turning off SSH sessions in Claude Desktop

**Proposed change:** block SSH sessions in Claude Desktop's Code tab. The author adds this to server-managed settings and deletes `sshHostAllowlist` from the managed settings file on employee computers:

```json
{
  "sshHostAllowlist": []
}
```

**Comment 1, on the value.** The empty array is correct. Desktop treats it as a list that no host matches.

**Comment 2, on the deletion. Blocking.** An unset key is not the same as an empty array: it restricts nothing. After each launch, until Desktop has fetched server-managed settings, a computer with no list can allow any host. Claude Desktop v4.16336.0 or later does check a copy of the server-managed list from an earlier fetch when it has one under 30 days old, but users can edit or delete that copy, so the change shouldn't depend on it.

**Comment 3, on keeping the old list instead. Also blocking.** Restoring the previous hosts on the computers would leave two different lists. Our highest-ranked managed source sets `managedSourcesBehavior` to `"merge"`. In that mode Desktop combines the server-managed list with the computer's and can allow a host that only one of them contains, so the old hosts could stay reachable.

**Requested fix.** Set the empty array in every managed source. The same rule holds for lists that do contain hosts: server-managed settings and each computer should carry an identical `sshHostAllowlist`, because users aren't held to both lists before the fetch, under another sign-in, or with merged sources. Reading this key from both places requires Claude Desktop v3.1623.0 or later.